**Why a new bucket begins with the account team**

The number of buckets is limited by Anthropic, which affects any plan to replace the one that holds a Claude organization's data under Enterprise Frontier Safeguards (EFS, in beta). Raise the change with your Anthropic account team ahead of time, before moving to the new bucket. This guidance is for organizations whose customer-owned storage runs on Google Cloud Storage.